**The `message` field on an uncoded 400 from `activate`**

`message` is where the instructions are when the Claude Admin API's External Storage `activate` request returns a 400 error that lacks `error.details.error_code`. That response means Anthropic refused the region, the project number, or the bucket name of your Google Cloud Storage bucket. An External Storage is Anthropic's record of the bucket, used for customer-owned storage in Enterprise Frontier Safeguards (beta). A failed setup check is different, because that 400 carries the code `storage_verification_failed`.